**How to start a plan with /sprint-planning**

The sprint-planning skill belongs to the product-management plugin in Anthropic's anthropics/knowledge-work-plugins repository on GitHub. It scopes work, estimates capacity, sets goals and drafts a sprint plan. These steps cover getting it running.

**Step 1: Install the plugin.** The plugin's README gives two commands:

```
claude plugin marketplace add anthropics/knowledge-work-plugins
claude plugin install product-management@knowledge-work-plugins
```

**Step 2: Invoke the skill.** Its usage line is:

```
/sprint-planning $ARGUMENTS
```

The argument hint is "[sprint name or date range]", so the text after the command is either the sprint's name or the dates it covers.

**Step 3: Have five inputs ready.** The skill asks for each of these:

- **Team:** who is on it, and how available each person is this sprint.
- **Sprint length:** the number of days or weeks.
- **Backlog:** what has been prioritized. It can be pulled from a tracker, pasted in or described.
- **Carryover:** anything unfinished from the last sprint.
- **Dependencies:** anything blocked on other teams.

**Step 4: Connect tools if you want the extra abilities.** The skill has a mode it calls "supercharged", which applies only when tools are connected. A connected project tracker lets it pull the backlog, create the sprint and assign items. With a calendar, it accounts for paid time off (PTO) and meetings in capacity. With chat, it can share the sprint plan with the team. Without those connections, the skill still works in its standalone mode.